**Q: Can the QuickDesign CLI take more than one reference photo per generation, or am I stuck with one?**

It can take several. The QuickDesign skill for Claude Code, published in the anthropics/claude-plugins-community repository, documents a multi-reference pattern for two commands. One is `quickdesign image generate --model nano-banana-2`, which performs image edits. The other is `quickdesign video generate --provider seedance`, which runs Seedance 2.0 R2V (reference-to-video). Both accept multiple reference images because the `--reference-image` flag is repeatable, so you write it once per photo:

```bash
quickdesign image generate \
  --model nano-banana-2 \
  --reference-image /path/to/avatar.jpg \
  --reference-image /path/to/product-side.jpg \
  --prompt "@Image1 holds a sneaker matching @Image2 exactly" \
  -o ./edit.png --wait
```

In the prompt, `@Image1` means the first photo you passed and `@Image2` means the second.